**Does `pause_turn` work differently with the Resumable Messages beta?**

Yes. `pause_turn` is the stop reason that the Claude API might return when it pauses the server-side loop for tools such as web search during a long turn. The usual way to continue is to pass the paused response back as-is in another request.

When the request enables Resumable Messages, a feature that is in beta, the paused response is continued with its resumption token. A continuation request that has Resumable Messages enabled but carries no token can return a 400 error, so code that turns the beta on needs to send the token when it continues a `pause_turn` response.